Anthropic's on-demand webinar "Claude for Marketing Ops and Analytics" teaches how to get started with Claude Cowork, which means setting it up with the connectors and skills that marketing ops workflows need. The webinar also covers how to turn reports into shareable dashboards and into follow-up tasks that a team can act on.